`otlp_attr_max_chars` is the Claude for M365 configuration key that changes the size cap on telemetry attributes. It takes a positive integer, clamped to the range 256 to 32,000. By default, the add-in cuts prompt, reply, tool-input, and tool-output attributes at 4,000 characters each and appends `…[truncated]`. Before raising the cap, confirm that your OpenTelemetry collector and tracing backend accept values of the new size. Many backends truncate or drop over-limit attributes at ingest, and a dropped span disappears from the audit trail entirely.